**Study notes: reading scope from Compliance API endpoints**

All endpoints of Anthropic's Compliance API in these notes begin with `/v1/compliance`, but they operate at different scopes. Four examples show the range, from the authenticated tenant to a single version of an artifact.

**Tenant.** `GET /v1/compliance/activities` has no identifier in its path. It lists compliance activities for the authenticated tenant.

**Organizations readable by the key.** `GET /v1/compliance/apps/sessions/local` also has no path identifier, but its scope is stated differently: it lists local sessions across the organizations that the key may read.

**One organization.** Two endpoints take an `{organization_id}` and report on that organization's configuration.

```
GET /v1/compliance/organizations/{organization_id}/settings
GET /v1/compliance/organizations/{organization_id}/security_posture
```

The `settings` endpoint retrieves the effective settings for the organization. The `security_posture` endpoint gets the organization's security controls and their current results.

**One artifact version.** These two endpoints are addressed by `{artifact_version_id}`, so each request concerns a particular version.

```
GET /v1/compliance/apps/artifacts/{artifact_version_id}
GET /v1/compliance/apps/artifacts/{artifact_version_id}/content
```

The shorter path returns metadata for the version and omits the content body. The longer path downloads the content of the version for compliance purposes.

The paths also fall into two layouts. Activities and organizations sit directly under `/v1/compliance`, while local sessions and artifact versions sit under `/v1/compliance/apps`.